Notes on revenue definitions, deal pipeline and app usage all go into every prompt of a language-learning company's BigQuery helper, even when the finance lead only asks how revenue moved last month.

An Agent Skill, a folder that Claude reads selectively, can split those notes by domain:

```
bigquery-skill/
  SKILL.md          (overview, points to reference files)
  reference/
    finance.md      (revenue metrics)
    sales.md        (pipeline data)
    product.md      (usage analytics)
```

For the revenue question, Claude reads `SKILL.md`, finds the pointer to `reference/finance.md`, and calls bash to read just that file. Both `sales.md` and `product.md` remain on the filesystem and consume zero context tokens until a request needs them. Loading only what each task requires is called progressive disclosure, and the filesystem-based model is what makes it possible.